**Q: We created a staging workspace and a production workspace in one Google Cloud project. I gave our CI job an IAM role for staging, so production is out of its reach, correct?**

No, that assumption is wrong. For Claude Managed Agents (beta) on Claude Models on Google Cloud (Anthropic managed), a Google Cloud IAM role takes effect across all the workspaces in the project. The role your CI job holds therefore applies to production just as it applies to staging, and it doesn't confine the job to the workspace you had in mind.

If staging and production deserve different levels of trust, give each its own Google Cloud project, and do the same for their vaults, which hold the credentials that agents use.